**Reference card: Claude Managed Agents self-hosted sandboxes**

| Item | Value |
|---|---|
| Status | Beta |
| Beta header | `managed-agents-2026-04-01` |
| Claude API | Beta |
| Claude Platform on AWS | Beta |
| Claude Models on Google Cloud (Anthropic managed) | Beta. You write your own worker, which calls the Environments Work endpoints. |
| Zero Data Retention (ZDR) | Not eligible, except for self-hosted Managed Agents under Legacy ZDR |
| Session transcripts | Kept until you delete them, because sessions are stateful resources |

The worker is the process on your infrastructure that claims work items from an environment's work queue and submits results back to sessions.

**Model IDs by family**

- Fable: `claude-fable-5-2`, `claude-fable-5-1`, `claude-fable-5`
- Mythos: `claude-mythos-5-2`, `claude-mythos-5-1`, `claude-mythos-5`, `claude-mythos-preview`
- Opus: `claude-opus-5-6`, `claude-opus-5-5`, `claude-opus-5`, `claude-opus-4-8`, `claude-opus-4-7`, `claude-opus-4-6`, `claude-opus-4-5-20251101`
- Sonnet: `claude-sonnet-5-6`, `claude-sonnet-5-5`, `claude-sonnet-5`, `claude-sonnet-4-6`
- Haiku: `claude-haiku-5-5`, `claude-haiku-4-5-20251001`

**Secured by Anthropic, in any environment**

Whether or not you host the sandbox, Anthropic protects the pieces that it operates. Those are the integrity of sessions and work queues, multitenant isolation, and agent-context minimization.

**Handed to you once you self-host**

- Hardening the sandbox image and runtime
- Controlling outbound network traffic
- Storing and rotating the environment service key
- Isolating untrusted workloads
- Setting the permissions that tools run with
- Retaining, redacting or deleting logs and session content
- Removing memory store working copies that a worker leaves behind